**Q: A teammate can select our MCP tunnel for an agent, but the picker shows me nothing. Same Claude Platform tunnel. What differs?**

Check which workspace your session is in. For MCP tunnels on Claude Platform (research preview), the agent MCP server picker lists a tunnel only when two conditions both hold: the tunnel is in the session's workspace, and it has at least one active certificate.

Since your teammate sees the tunnel, the workspace is the likely difference, so open your session in the workspace where the tunnel was created. If the tunnel were missing even in that workspace, the other condition would be the one to fix: register a CA certificate so the tunnel has an active certificate.